Alejandro is about to relabel an archive of old support tickets in one enormous Message Batch. He has no use for a trace per ticket, and his plan was to filter them out after they arrive.

He can stop them from being sent. The Claude API emits an OpenTelemetry span named `anthropic.messages.create` when it processes a request in a Message Batch. To turn these spans off for one batch, he sends that batch's create request with a `traceparent` header, the header that carries trace context, with the sampled flag off:

```
traceparent: 00-4bf92f3577b34da6a3ce929d0e0e4736-00f067aa0ba902b7-00
```

The choice is made per batch, on the create request. If Alejandro creates the batch through the Anthropic SDK, the sampled flag follows his application's sampler, so the sampler's decision for that call determines whether the batch's spans are turned off.